# A recording bot on the Zoom Linux SDK, stage by stage

These stages trace a recording bot built with the Zoom Meeting SDK for Linux, following the guide in the Zoom plugin for Claude.

**Before coding.** Read the raw media examples: GetRawVideoAndAudioExample (subscribing to raw streams), GetRawVideoAndAudioAPIExample (API-based raw data access), SendRawVideoAndAudioExample (custom media as a virtual camera/mic) and SendRawVideoAndAudioWithRTMSExample (raw data with RTMS integration).

**At compile time.** Some SDK headers omit their own dependencies. If `AudioType` or `time_t` is undefined, try putting `<ctime>` and `<cstdint>` before the SDK headers, including related SDK headers in dependency order, or checking which header defines the type.

**At join time.** According to the guide, from March 2, 2026, an app joining a meeting outside its account must be authorized through `JoinParam`. The choices are `app_privilege_token` (App Privilege Token, or OBF, recommended for bots), `userZAK` (Zoom Access Key) and `onBehalfToken` (On Behalf Token, for specific use cases).

**After joining.** With `rawdata/rawdata_audio_helper_interface.h` included and `ZoomSDKAudioRawData` written as a subclass of `IZoomSDKAudioRawDataDelegate`, subscribe to audio:

```cpp
IZoomSDKAudioRawDataHelper* audioHelper = GetAudioRawdataHelper();
audioHelper->subscribe(new ZoomSDKAudioRawData());
```

**After the meeting.** Play the raw video, or convert it alone:

```bash
ffplay -video_size 640x360 -pixel_format yuv420p -f rawvideo video.yuv
ffmpeg -video_size 640x360 -pixel_format yuv420p -f rawvideo -i video.yuv -c:v libx264 output.mp4
```

The `-video_size` value is the frame's dimensions, which can be checked in the output filename. `yuv420p` names the I420/YUV420 planar format, and `rawvideo` means there is no container.

**Final output.** One ffmpeg command takes both inputs, each with its format flags, and writes a single MP4:

```bash
ffmpeg -video_size 640x360 -pixel_format yuv420p -f rawvideo -i video.yuv \
       -f s16le -ar 32000 -ac 1 -i audio.pcm \
       -c:v libx264 -c:a aac -shortest output.mp4
```